**Q: The prebuilt XML agent prompt already defaults the chat history to blank, so I can leave it out of my Claude agent's input mapping, right?**

Leaving it out has a cost: without `chat_history`, tool usage has no context of previous interactions. For that reason the Claude Cookbook's Python tutorial "Claude RAG agents with LangChain v1" (March 14, 2024, langchain 0.1.11) maps it explicitly in the dictionary that starts its XML agent chain, next to `input` and `agent_scratchpad`:

```python
# without "chat_history", tool usage has no context of prev interactions
"chat_history": lambda x: x["chat_history"],
```

You're correct that the `hwchase17/xml-agent-convo` prompt from LangChain hub presets `chat_history` to an empty string. The mapping passes along the value supplied when the agent is invoked.